**Q: Outliers excluded from an analysis. What should the write-up say?**

It should say what was done. The statistical-analysis skill in Anthropic's Data Analyst plugin tells Claude to report its handling of outliers and gives this model sentence: "We excluded 47 records (0.3%) with transaction amounts >$50K, which represent bulk enterprise orders analyzed separately." The figures are illustrative, but the sentence shows five pieces of information. It gives the number of records excluded (47), their share as a percentage (0.3%), the cutoff used (transaction amounts above $50K), what the records represent (bulk enterprise orders), and the fact that they were analyzed separately.